**I'm building a daily report and need the Managed Agents sessions started on one particular day. How do I set a time window, and are the boundaries included?**

List Sessions (`GET /v1/sessions`, in the Claude API's Managed Agents beta) has four date-time query parameters for creation time. `created_at[gt]` returns sessions created after a time, excluding that instant, while `created_at[gte]` includes it. `created_at[lt]` returns sessions created before a time, exclusive, and `created_at[lte]` is the inclusive form. For a single day, use an inclusive start and an exclusive end:

```bash
curl -g "https://api.anthropic.com/v1/sessions?created_at[gte]=2026-03-15T00:00:00Z&created_at[lt]=2026-03-16T00:00:00Z" \
    -H 'anthropic-version: 2026-10-21' \
    -H 'anthropic-beta: managed-agents-2026-04-01' \
    -H "Authorization: Bearer $ANTHROPIC_API_KEY"
```

The `-g` flag keeps curl from treating the square brackets as a pattern.